# Reply to a colleague: only the second MCP tunnel host has the wrong ID

Hi Dana,

You wrote that your Claude Enterprise MCP tunnel runs on Docker Compose, the first host is fine, and the host you added later has a wrong `TUNNEL_ID` in `.env`. The fix depends on where the server certificate came from, and you should follow just the matching steps.

**If the setup component issued the certificate,** leave the first host alone. There is no need to remove its stored domain or run setup. On the added host, correct `.env` and, since the ID is new, store a connect token for the correct tunnel. Then copy the first host's certificate to that host only. The copy procedure applies the change.

Had the first host been wrong as well, the order would be longer: remove the stored domain and rerun setup on the first host, apply the change there, correct each host added from it, and finally copy the new certificate to those hosts.

**If your team supplied the certificate,** begin with the certificate checks against the correct domain and renew on a failure. Next fix `.env` on the added host and store a connect token there for the new ID. Don't leave it for later, because a host with a wrong value goes on taking calls and failing them. Apply the change on every host whose `.env` or token changed, never two at once.

Finish with a tool call through the tunnel in either case.

One caveat: a research preview tunnel must be on release 3.0.0 or later for these steps.

Best,
Marek